**Going through all the Managed Agents security settings by hand is tedious. Can Claude Code audit my setup, and will it start editing my config if I let it?**

Claude Code can audit it, and the check is read-only. The Claude API skill that ships with Claude Code includes a `managed-agents-secure` command:

```text
/claude-api managed-agents-secure
```

It compares an agent, its environments, and its vaults with Anthropic's guide to securing a Claude Managed Agents (beta) deployment. The command changes nothing. What you get is a report listing each setting to change alongside its recommended value, plus the questions that only you can answer. Applying the changes is left to you.